`attested_at` has two jobs in a row 10 mismatch of the Compliance API's daily Security posture check, the case where the response shows an attestation that no stored activity matches. It starts the 15-day wait before you store and flag a placeholder, the stand-in for the missing activity. It is also where you begin reading the Activity Feed again, inclusive, when you have stored nothing for the control; otherwise begin at your newest stored activity for that control. On your first run for the organization, the placeholder is stored at once with no review.